Signing up for an app in the course of connecting it to Claude isn't possible for users on a Claude Enterprise plan. An Enterprise user who expects to register with the app during that connection step will find the option unavailable. The restriction belongs to signing in to other apps with Claude, a beta feature for using a Claude account to sign in to another app.